Grouping a Kanban view into swimlanes by assignee, epic or priority, or using none, is controlled by `swimlaneBy` in the Canopy app's specification. An optional JQL-like `filterQuery` filters the view, and an optional `wipLimit` caps work in progress for a column. Columns also have a sort order, an optional color and a `statusCategory` of todo, in_progress or done. These fields make up the board entity, default name "Board" and allowed more than once per project, in prompts/canopy/BUILD_PLAN.md of Anthropic's archived repository riv2025-long-horizon-coding-agent-demo.